Anthropic's Claude Security plugin for Claude Code derives its CWE data from the Common Weakness Enumeration catalog, Version 4.20. The MITRE Corporation publishes that catalog at https://cwe.mitre.org/. The data in question is the plugin's mapping of CWE identifiers to entries of the CWE-1003 view, together with those entries' titles. Its use in the plugin falls under the CWE Terms of Use, found at https://cwe.mitre.org/about/termsofuse.html.